Measuring a prompt's size with the Claude API before sending it, and handing over many requests as one batch, are two jobs that a Swift app cannot do from a `LanguageModelSession` backed by Claude. Apple's Foundation Models provider protocol has no concept matching either job. As a result, the beta package Claude for Foundation Models offers neither token counting nor batch processing. For direct Messages API access from a language other than Swift, Anthropic provides the Client SDKs.